An IT administrator gets two tickets on the same morning. One engineer, whose Claude Code is set up for Amazon Bedrock, can't send work to the cloud from her terminal. Another, who routes traffic through a company gateway, asks whether he will be blocked too.

Both cases turn on the requirements of the `--cloud` flag in Claude Code, which starts or messages cloud sessions. The flag needs a claude.ai account, and the organization's `allow_remote_sessions` policy has to be enabled. It is unavailable when Claude Code is configured for Amazon Bedrock, Google Cloud's Agent Platform, or any other third-party provider, which explains the first ticket.

The second engineer is not excluded if his LLM gateway is configured only through `ANTHROPIC_BASE_URL`, because this check doesn't treat that setup as a third-party provider. He still has to sign in with `claude auth login`.